A "black screen" in the Zoom Meeting SDK for web is not always a layering problem. The Zoom plugin's Meeting SDK troubleshooting guide first raises `#zmmtg-root`, the Client View root container, above the app with `z-index: 9999 !important`, then lists other causes if the screen stays black. Camera permission may be denied or no video started. In Component View, the container may be `display:none` or have `height: 0`. Global CSS resets may also be breaking Zoom's layout.